Waiting for a weekly schedule to fire is a slow way to learn whether a Claude Managed Agents deployment (beta) works. A developer can start a run immediately, and that run counts as the smoke test. Afterward, the results are found by reading `session_id` from the newest `deployment_runs` entry, opening the Console URL for that session and calling `files.list(scope_id=session_id)` in Python for the artifacts. The endpoint that triggers the manual run is:

```
POST /v1/deployments/{id}/run
```